# Effort as the yardstick for other levers

Effort is the setting, with levels such as `low`, `medium` and `high`, that moves a Claude model along its own curve of score against spend. Several other cost levers on Claude Platform make sense only when measured against that curve.

**Against a second model.** Sweeping effort on the current model comes first, and most workloads need nothing further. When the sweep exposes a gap, the stronger model alone at low effort gets priced next. A pairing has to outperform the single model's whole curve.

**Against an advisor.** The advisor tool (beta) lets the working model, the executor, consult a stronger one. On an internal agentic-coding benchmark, Claude Opus 5.5 at `high` with Claude Fable 5.1 advising reached 90.1% at $2.92 per attempt. That was 1.7 points more than the executor alone, at the edge of run-to-run noise, for about 2.1 times the cost, and it landed roughly on Opus 5.5's own effort curve.

**Inside a pairing.** Effort also affects whether advice is requested. With earlier models on SWE-bench Pro, lowering the executor's effort turned a pairing that consulted on most tasks into one that consulted on few, and its score fell below the lone executor at default effort.

**Against time pressure.** An agent finishes sooner and costs less when it is told that time matters (in the system prompt or the first `user` message) and is shown the elapsed time with every request. A few points of score can go with it, so developers test on their own tasks first. In Anthropic's Opus 5.5 runs, `low` effort cut time and cost further but gave up more score. The Claude Cookbook's "Multi-agent teams under latency pressure and budgets" shows both time changes in code for a team of agents.